Web search in the Claude API supports subpaths in its `allowed_domains` and `blocked_domains` filters, and a subpath entry matches anything that follows the path. The entry below matches `example.com/blog/post-1`:

```json
{
  "type": "web_search_20250305",
  "name": "web_search",
  "allowed_domains": ["example.com/blog"]
}
```

Web fetch works differently. It matches on the domain only, so the same entry, or any other that includes a path, never matches a web fetch URL.